When `api.example.com` has to be allowed in a Claude Managed Agents cloud environment (beta `managed-agents-2026-04-01`), the networking type stays `limited` and the host is listed by name. This request body for `POST /v1/environments` does that while also allowing package managers and MCP servers:

```json
{"name": "restricted-env", "config": {"type": "cloud", "networking": {"type": "limited", "allow_package_managers": true, "allow_mcp_servers": true, "allowed_hosts": ["api.example.com"]}}}
```

The array that holds the host is `allowed_hosts`, found inside `networking`, which in turn is inside `config`.